Lena, a junior developer at a nonprofit, is writing a script that prints an identifier for whichever level supplies each Claude Tag setting in a Slack channel. For two of the levels she cannot find any field to print and assumes she has missed something.

She has not. In the Anthropic Terraform provider (public beta), the `anthropic_beta_claude_tag_slack_channel` resource's read-only `sources` attribute gives the settings level each setting comes from. Under `sources.enabled`, `sources.environment_id` and `sources.guest_policy`, the `default` and `slack_default` levels are nested objects with no documented attributes. The other four levels carry identifiers:

```
default                (no attributes)
slack_default          (no attributes)
slack_channel          slack_channel_id
slack_parent_channel   slack_channel_id
slack_workspace        slack_workspace_id
slack_grid_channel     slack.channel_id, slack.workspace_id
```

Lena's script prints the level name alone for `default` and `slack_default`, and prints the name plus identifiers for the rest.